Suppose an administrator wants Claude Code to block skills and hooks from user and project sources but leave agents and MCP servers unlocked. An array in `managed-settings.json` expresses that choice, and its allowed entries are the four surface names `"skills"`, `"agents"`, `"hooks"`, and `"mcp"`. To cover all four at once, the administrator writes `true` in place of the array. Both forms are values of `strictPluginOnlyCustomization`, which works only in managed settings:

```json
{ "strictPluginOnlyCustomization": ["skills", "hooks"] }
```